Half of a team lead's programmers work in VS Code and the rest use JetBrains, and none of them wants to leave a familiar editor to get AI help. Bito offers IDE extensions for this case. An IDE is the development environment in which a programmer writes code. According to Anthropic's case study on Bito, the extensions integrate Claude's capabilities into popular development environments like VS Code and JetBrains. The stated purpose is to make AI assistance available where developers need it without disrupting established workflows. Because both of the team's environments are named, each group could keep its current setup. The extensions are one of three Claude-powered Bito tools that the case study lists, along with the AI Code Review Agent and Bito Wingman.